**Auto-enlarge on a timer never works**

Jun wants a quiz app to grow by itself two seconds after it appears in Claude. The timer fires and nothing moves. His manual button fails too, because it cancels the mouse press for styling reasons.

The quiz is an MCP App view, one rendered instance of the app's UI. Claude refuses a `fullscreen` request without a recent click or key press in the view, such as a request when the view loads or from a timer. The view must also have focus, so a button that requests `fullscreen` shouldn't cancel `mousedown`. Jun removes the cancellation and calls the MCP Apps SDK directly in the handler:

```ts
expandButton.addEventListener("click", async () => {
  await app.requestDisplayMode({ mode: "fullscreen" });
});
```

To ask for the side panel without a click, his server sets `preferredDisplayMode` to `fullscreen` in `_meta.ui` of the `ui://` resource.